A freelancer building a landing page for a supplement brand knows the mood he wants, yet his one-line request to Claude Sonnet 5 yields a look he did not choose. Claude Sonnet 5 might fall into a default visual style on open-ended briefs. Specifying a concrete alternative reliably overrides that default, because the model follows explicit specs precisely.

A spec can cover direction, colors, corners, type, structure and motion:

```text
Direction: cold monochrome, pale silver-gray deepening into blue-gray and near-black.
Palette: #E9ECEC, #C9D2D4, #8C9A9E, #44545B, #11171B.
Use 4px corner radius across cards, buttons, inputs, and media frames.
Typography: square, angular sans-serif with wider letter spacing.
Structure: hero, benefit grid, ingredients section, cta.
Hover: transition: all 160ms ease out.
```

Each line gives Claude Sonnet 5 an exact decision to implement in place of its own default.